An engineering lead might spawn a reviewer, a test writer or a copy of itself directly, yet use only the reviewer when it starts a workflow run across many files. Claude Managed Agents (beta) supports that split because the rosters are configured separately. The full team goes in `subagents.predefined_agents`, the shorter list goes in `workflows.predefined_agents`, and each block of the `multiagent_20261001` config also sets `inline_agents` for itself. In the Python SDK, with `reviewer` and `test_writer` as existing agents:

```python
spawnable = [reviewer.id, test_writer.id, {"type": "self"}]
for_runs = [reviewer.id]

multiagent = {"type": "multiagent_20261001",
              "subagents": {"type": "enabled", "predefined_agents": spawnable,
                            "inline_agents": {"type": "disabled"}},
              "workflows": {"type": "enabled", "predefined_agents": for_runs,
                            "inline_agents": {"type": "disabled"}}}
```